**We have a Node backend in TypeScript, a .NET worker and a Go service. Can I write `AnthropicAWS` in all three, like the Python examples for Claude Platform on AWS do?**

No. That spelling belongs to Python, and each of your three languages has its own client name and install command.

| Language | Install | Client |
| --- | --- | --- |
| TypeScript | `npm install @anthropic-ai/aws-sdk` | `AnthropicAws` |
| C# | `dotnet add package Anthropic.Aws` | `AnthropicAwsClient` |
| Go | `go get github.com/anthropics/anthropic-sdk-go/v2/aws` | `anthropicaws.NewClient()` |

Watch the capitalization in TypeScript, where the name ends in `Aws`, not `AWS`. In Go you create the client by calling `anthropicaws.NewClient()`. All three handle SigV4 signing, the region-based base URL and the `anthropic-workspace-id` header for Claude Platform on AWS, and the client is in beta.